**Q: I reloaded a saved conversation in a new service, sent it to the Claude API, and got the 400 below. I never wrote a "fallback" tag anywhere. Where does it come from?**

```text
messages.{i}.content.{j}: Input tag 'fallback' found using 'type' does not match any of the expected tags: {tags}
```

It comes from your saved history. An earlier response used server-side fallback, the beta that retries a refused request on another model, and that response included a content block of type `fallback`. This `invalid_request_error` appears when the history holds such a block and the request has no `server-side-fallback` beta. In the message, `{i}` is the position of the message and `{j}` is the position of the block within its content. Have the new service send `server-side-fallback-2026-07-01` on this request and on every other request of the conversation.